**Q: What has to be in each Kubernetes Job for Binder Gauntlet?**

The "Bounded jobs only" rule in the Binder Gauntlet cluster guide (anthropics/life-sciences) sets the list. Every Job has:

- `backoffLimit: 0`
- an `activeDeadlineSeconds`
- CPU, memory and GPU limits
- `automountServiceAccountToken: false`
- no secrets mounted
- no network use

The Job's command also tees its own output to `/work/logs/`, on the work volume that every job mounts at `/work`, so that the log survives if the deadline kills the job. On Slurm the equivalent is shorter: each batch script carries `--time` and writes its log to the shared folder. This rule is one of six that you paste into your first message to the Claude Code session.